**Pre-release checklist for a PHP application built on Claude Managed Agents**

Go through these checks before the application takes production traffic. In Managed Agents, an agent is a persistent, versioned configuration object, and sessions are started against it.

1. **Dependencies.** Confirm that Composer has installed Guzzle as well as the Anthropic SDK. The pair is added with `composer require "anthropic-ai/sdk" "guzzlehttp/guzzle"`.

2. **Explicit keys.** Search the code for `apiKey:`. The PHP client does accept `new Client(apiKey: 'your-api-key')`, but that constructor form is only for situations in which a particular key must be injected. Each match should have such a reason. Otherwise use `new Client()`, which resolves credentials from the environment.

3. **Agent creation.** Search for `agents->create`. A match in a controller, or in anything else that runs per request, blocks the release: in production the call belongs in one-time setup. Creating agents or environments from PHP at all is intended for projects that have to provision them programmatically.

4. **Ownership.** Check who creates and updates resources. In the recommended split, the Anthropic CLI (`ant`) handles the control plane, meaning creation and updates of agents and environments. The application handles the data plane, meaning sessions started with the stored agent ID.

5. **Agent references.** Read each `$client->beta->sessions->create` call and decide whether it should state a version. Passing `agent: $agent->id` identifies the agent by ID alone. The typed alternative names the version as well:

```php
agent: BetaManagedAgentsAgentParams::with(id: $agent->id, version: $agent->version),
```

That line is written for PHP SDK 1.0.0 or later. An application that uses it needs the agent's version on hand as well as its ID.